**A screenshot tool whose pictures never arrive**

An app connects a remote Model Context Protocol server with a screenshot tool through the Messages API's beta MCP connector, yet no images come back. The beta header is the first thing to check. Neither `mcp-client-2025-11-20` nor `mcp-client-2026-09-15` supports images from MCP tools. Swapping the existing header for `mcp-client-2026-11-21`, on a platform that accepts it, enables them. The app should still cope with a missing picture, because the API omits some images even under that version. Tool images can also carry text intended to steer Claude, so the server must be a trusted one.